# Following the server API key through a self-hosted install

Applications that call a self-hosted Claude Managed Agents server on Kubernetes include the server API key in their requests. Tracing that key explains several setup rules. The names below belong to a new install; `earlierNames: true` in the server values file changes them.

The key rests in the `CMA_SERVER__API_KEY` field of the Secret `cma-server-keys`, in the namespace `cma-server`. The `ant` CLI takes it, decoded, as `ANTHROPIC_API_KEY`:

```bash
export ANTHROPIC_API_KEY=$(kubectl -n cma-server get secret cma-server-keys -o jsonpath='{.data.CMA_SERVER__API_KEY}' | base64 -d)
export ANTHROPIC_BASE_URL=http://127.0.0.1:8400
```

On a first test, the key travels over a forwarded port, addressed as `127.0.0.1` and not `localhost`:

```bash
kubectl -n cma-server port-forward --address 127.0.0.1 svc/cma-server 8400:8400
```

The `--address` flag makes this command fail if the port is taken. That failure matters, because whichever program holds the port could read keys sent there. Free the port and rerun the command before continuing.

For clients outside the cluster, the concern is that port 8400 serves plain HTTP. Before they connect, place a TLS-terminating load balancer or ingress ahead of the `cma-server` Service. Among its duties: leave paths and headers unchanged, pass responses unbuffered, cache nothing, and never resend a `POST` that a server has accepted.

Protecting the key covers traffic into the server. Traffic out of sandbox pods, where agents' tools run, is set by `egress.mode`. Choose the narrowest workable mode, since a prompt injection can direct data to any reachable address. The server's own model calls and MCP connections fall outside that setting, work in every mode, and can still carry data that an agent sends.